**Is there a `.me` or `.info` accessor?**

*Saw `/v1/organizations/me` in a curl snippet. What's the Python equivalent, `client.beta.organization.me`?*

No sub-resource accessor is involved. Organization info in Anthropic's Admin API comes from calling `retrieve()` directly on `client.beta.organization`, and that call maps to `GET /v1/organizations/me`:

```python
org = client.beta.organization.retrieve()
```

The `ant` CLI follows the same shape. Other admin commands append a colon and a resource name, as in `ant beta:organization:users list`, but this one puts the operation right after the base command:

```bash
ant beta:organization retrieve
```

The Go SDK names the operation differently: organization info there is `Organization.Get(ctx)`. The `client.beta.organization` accessor is in SDK releases from August 26, 2026 on.